**My OAuth login to a remote MCP server fails somewhere and I can't tell where. Can the MCP Inspector show me each step? And will it dump my tokens into the log?**

Add `--oauth-debug` to the MCP Inspector CLI command, or to `mcpdo connect`. Each OAuth step prints to stderr as it happens, even when you also pass `--quiet`. The output covers:

- the metadata URLs and their statuses
- the client registration request and response
- the authorization URL
- the token request and response

Tokens, codes, verifiers and client secrets are redacted in that output.

```bash
mcp-inspector --cli "$URL" --transport http --oauth-debug --method tools/list
```

Because the trace goes to stderr, capture that stream if you want to save it.